**Which event field tells me whether a Managed Agents tool call was permitted?**

Read `evaluated_permission`. In Claude Managed Agents it holds the outcome of the permission check for a tool call, and its value is `"allow"`, `"ask"` or `"deny"`. It appears on three event types: `agent.tool_use` for the prebuilt tools, `agent.mcp_tool_use` for tools from connected MCP servers, and `agent.custom_tool_use` for custom tools that your own application runs. The field is not tied to the `auto` policy; events carry it under any permission policy, including `always_allow` and `always_ask`. One exception needs handling in your code: `evaluated_permission` is absent on some `agent.custom_tool_use` events, so don't assume that every custom tool event has it.